How can the decision table of the Compliance API's daily Security posture check judge a control whose attestation has no matching stored activity? You copy what the response entry says into a stand-in, mark it as having no activity, and let the table read it as an `attested` activity dated at that `attested_at`. Its value is the one paired with its `status`, if any: `accepted_risk` for `attested_accepted_risk` or `failed_check_accepted_risk`, for instance. This stand-in is the row 10 placeholder.